**Timeline: selected changes in Claude Code 2.1.301 to 2.1.303**

Claude Code is Anthropic's agentic coding tool for the terminal and IDE. These entries come from its changelog, oldest first.

**2.1.301**

- Vim mode gained the `%` motion, which jumps to the matching bracket and works alone or with d/c/y.
- VS Code began rendering LaTeX math in Claude's responses: `$$` and multi-line `\[ … \]` blocks, plus inline `$…$` and `\(…\)` math.
- The `claude-api` skill gained OpenTelemetry tracing guidance, which includes setting up trace destinations with the `ant` CLI.
- Switching to a model with a smaller context window was improved. When the conversation is too long for the new model, the previous model summarizes it first.

**2.1.302**

- `/config` received an `Idle compaction` row that turns idle compaction off or back on. Notices that follow an idle compaction now explain how to turn it off.
- `/design-sync` and `/design-login` began showing a notice about the closing of standalone Claude Design (claude.ai/design).
- Claude Tag admin settings were reorganized so that Claude's access appears in four tabs: Bundles, Connectors, Skills and plugins, and Channels. Repository search in those settings was improved to cover up to 100 connected GitHub accounts and to find private repositories past the first 5,000 of a GitHub App install.

**2.1.303**

- The changelog lists only "Bug fixes and reliability improvements".

**By December 14, 2026**

- Standalone Claude Design closes by this date, according to the notice added in 2.1.302.